A seasonal tour operator is about to stop using Access Transparency and may return to it next year. Its developer is writing a script to scrape the signed event history, fearing it will be wiped, and plans to switch off the daily check afterwards.

Nothing is deleted when an organization stops using Access Transparency. Its transparency log (beta), the signed, append-only record of Access Transparency events, stays readable and verifiable through the same Compliance API endpoints. The daily job, for instance `axt-verify run` with Anthropic's open-source verifier, should keep going as before.

If the operator enables Access Transparency again later, the same log continues. Consistency proofs, which show that the current log extends an earlier signed checkpoint unchanged, span the gap. A checkpoint saved before the pause can therefore be linked to one published after the return.